Pressing Enter or clicking opens an issue from the board, and pressing Space selects it. The item being acted on is white, with a subtle shadow, 8px rounded corners and 12px of padding. It fits a type icon and key, a summary truncated at 2 lines, story points, no more than 3 labels, and the assignee's avatar next to the due date. This is the Kanban issue card of Canopy, a JIRA-like project management app, as defined in `prompts/canopy/BUILD_PLAN.md` in Anthropic's archived anthropics/riv2025-long-horizon-coding-agent-demo repository.